**With Claude Managed Agents, can I just regex the 429 message text to spot the spend cap?**

Don't. It's true that Claude Managed Agents, like other APIs that leave out the spend-cap error code (`enforced_spend_limit_reached`, which the Messages API puts in `error.details.error_code`), gives you nothing but the `message` to tell a spend-cap 429 from an ordinary rate-limit 429. Even so, your code shouldn't match on that text.

Design around the ambiguity instead. Put a firm ceiling on how many times you retry after any 429. A spend-cap 429 will fail on every attempt until access resumes, so an unbounded retry loop would spin without ever succeeding. When you reach the ceiling, stop and surface the error so that a person can read the message.